A school-bus routing tool still runs on Claude Haiku 4.5, and its developer would like Claude to reconsider the route after each traffic lookup rather than reasoning only once up front.

Reasoning between tool calls is called interleaved thinking. Claude Haiku 4.5 and Claude Opus 4.5 get it through one combination only: extended thinking, which is deprecated, plus a beta. On the Messages API, the request must carry this beta header:

```text
interleaved-thinking-2025-05-14
```

Both parts are required, because interleaved thinking under extended thinking needs the beta, and these two models interleave in no other way.

A newer model avoids the deprecated path. For Claude Haiku 5.5, the status of interleaved thinking in the Messages API is available rather than beta, and it comes with adaptive thinking, on by default.